# Testing whether auto mode's server-side review reaches self-hosted sessions

Claude Code sessions in auto mode can use a server-side classifier review. On self-hosted runners, which belong to self-hosted environments (public beta on Team and Enterprise plans), an operator can test whether that review actually arrives. The result matters because a session in auto mode that lacks the review can pause to ask for approval, can have actions denied, or can fall back to classifier requests that some accounts are billed for.

The test requires Claude Code v2.1.341 or later, both on the runner and in the session.

Begin by starting a single runner yourself, configured like the rest of your fleet, as the only runner in a test environment. At claude.ai/code, open a session in that environment and pick **Auto** from the mode dropdown. Ask Claude to run a shell command that writes a file:

```bash
touch /tmp/auto-mode-check
```

Next, search the runner's stdout, or the file named by `--log-file`, for `auto mode server check`. The log identifies the session with a different prefix than the browser does: copy the ID from the session's claude.ai/code URL and swap `session_` for `cse_`.

The session is reporting that the review reached it when every matching line ends in `on`:

```text
[runner:session] <session-id> auto mode server check, as the session reports it: on
```

This wording can change in any release.

Claude Tag sessions are an exception. Where Anthropic hasn't turned the review on for them, they can run without it and show `off reason=anthropic` or `off reason=set_by_server`.